**What's the feature called that changes Claude's instructions mid-chat?**

*A coworker mentioned steering Claude with new operator rules partway through a session. Where does that exist, and can any model do it?*

That is mid-conversation system messages, and only select Claude models support them. Two products offer them. With the Messages API, you append a message whose `role` is `"system"` to `messages`, at the spot where the instruction should begin to apply:

```json
{"role": "system", "content": "Answer in French from here on."}
```

With Managed Agents, you send a `system.message` event instead. On data handling, the feature is eligible for HIPAA readiness and for zero data retention, though zero data retention carries restrictions for Covered Models. If your model lacks support, migrate to one that has it or use the top-level `system` field.